The direct message (DM) with Claude is the easiest place in Claude Tag to try things before anyone else sees them. A DM is not visible to any channel, so you can shape a draft there while it is still yours alone. It also works for a question you would rather not post in a channel where teammates would read it.